**The upgrade to `anthropic` 1.x is supposed to be a small step, so surely my `body=b"..."` call in Python survives untouched?**

It doesn't. Raw `bytes` as `body=` worked in the 0.x SDK, and it is one of the breaking changes in 1.x, where `body=` on `client.get/post/put/patch/delete` is always JSON-serialised. The line needs two edits. Move the bytes to `content=`, and change the response type from `httpx.Response` to `httpx2.Response`, because the SDK's HTTP layer moved from `httpx` to its maintained fork `httpx2`.

```python
# 0.x
client.post("/v1/example", body=b"raw payload", cast_to=httpx.Response)

# 1.x
client.post("/v1/example", content=b"raw payload", cast_to=httpx2.Response)
```

Search your project for the other low-level calls too, since the same rule covers all five methods.